A Docker Compose setup of an MCP tunnel in Claude Enterprise is a two-role job. The engineer works on a Linux host, deploys the tunnel stack there, and runs the setup commands in bash or zsh. The Owner, meaning someone who holds the Owner or Primary Owner role, carries out every step that happens inside claude.ai. Docker Compose is the route for a Linux host; a Kubernetes deployment of the same tunnel uses Helm instead.